**First time adding a custom CA to self-hosted Claude Managed Agents on Docker Compose, and `SSL_CERT_FILE` isn't set. Is dropping the cert in the folder enough?**

That's only the start. The full list:

1. Save the certificate as `ca.pem` next to `docker-compose.yml`.
2. Run `chmod go+r ca.pem`.
3. In `docker-compose.yml`, uncomment the mount to `/etc/cma-server/ca.pem`. If the `cma-server` service has a `volumes:` list of its own, add the mount there as well.
4. Put `SSL_CERT_FILE=/etc/cma-server/ca.pem` in `.env`.
5. Restart with `docker compose up -d --force-recreate cma-server`, which fails any check in progress.

Upgrades need follow-up: each time, copy `ca.pem` and redo the `docker-compose.yml` edits before starting the new stack.